# Decision guide: where and how to change a Claude Tag Bundle

A Claude Tag Bundle groups the connectors, Plugins, repositories, credentials, and domains that Claude can use in a Slack channel or workspace under one name. These questions settle whether a change belongs in claude.ai or in the beta Update Bundle endpoint of the Claude API, and which field it needs.

**Does the change touch connectors, or delete the Bundle?** Go to claude.ai, the only place that offers those two operations. Creating a Bundle and editing it work in both claude.ai and the API.

**Is the Bundle managed in claude.ai?** Some are. Update Bundle answers HTTP 400 for such a Bundle, so the endpoint is not a route for changing it.

**Should the text record the Bundle's purpose?** Send `description`, an optional string or null that says what the Bundle is for. It holds up to 2,000 bytes of UTF-8. White space at the start and end is removed, and null or a blank value clears the field.

**Should the text direct Claude?** Send `instructions`, also an optional string or null, with room for 10,000 bytes of UTF-8. This text is added to the instructions of every session that can use the Bundle. Null or an empty string clears it.

| Need | Route |
|---|---|
| Change connectors | claude.ai only |
| Delete the Bundle | claude.ai only |
| State the purpose | `description`, up to 2,000 bytes |
| Guide Claude in sessions | `instructions`, up to 10,000 bytes |

For example, "Access for the docs team" belongs in `description`, while "Link the commit when you mention a change" belongs in `instructions`.